"It isn't throwing errors, so do we need to touch it?" asks the maintainer of a ski resort's snow report writer. The Go service runs on Sonnet 4.6 and gives Claude a fixed reasoning allowance through the Anthropic Go SDK's `ThinkingConfigParamOfEnabled(budgetTokens)`.

On Opus 4.6 and Sonnet 4.6 that helper is deprecated, which is a step short of removed. The mode to use on both models is adaptive thinking, where Claude decides for itself when and how much to think. The replacement is short:

```go
adaptive := anthropic.ThinkingConfigAdaptiveParam{}
params.Thinking = anthropic.ThinkingConfigParamUnion{OfAdaptive: &adaptive}
```

Making the change now also clears the way for a later upgrade. The budget helper is fully removed on Opus 4.7+, Sonnet 5+, and Fable and Mythos 5/5.1/5.2, where sending it returns a 400.